**Claude Tag isn't following my workspace instructions in a channel shared across our Enterprise Grid workspaces. Can I override that for just this channel?**

No per-channel override exists for these channels. In a channel shared across Slack Enterprise Grid workspaces, Claude Tag, where it answers, uses only the settings on the Slack page, which is the organization-wide root scope in the Claude Tag admin settings. Access bundles, instructions, and memory set at the workspace or channel level don't reach it, which explains why your workspace instructions have no effect there. Anything you want Claude Tag to follow in a Grid-shared channel has to come from the Slack page's settings.